**Which organization a project belongs to**

The organization that owns a project appears in two forms when the Claude Compliance API returns the project from `GET /v1/compliance/apps/projects/{project_id}`. One form is a tagged ID such as `org_015eofRkKpogX7uDKUyvBTph`; it sits in `organization_id`, a field marked deprecated. The other form is a UUID such as `a1b2c3d4-e5f6-4789-a012-3456789abcde`, and its field carries no deprecation mark. That second field is `organization_uuid`.